# Decision guide: raise the effort or switch the model in Claude Code?

When Claude Code returns disappointing work, there are two dials to consider. The model determines capability and knowledge. The effort level determines how hard that model works and has no effect on what it knows. Both affect cost, and effort matters for token usage on every model.

**Ask first: did the model not know enough, or did it not try hard enough?**

- It knew enough but tried too little: change effort.
- It knew enough but worked too hard: this is also an effort problem.
- Changing effort does not fix it, and you are not on the most capable model: the model you picked likely lacks the knowledge or capability, so change the model.

Switch models only after more effort has failed.

**When is going above the default justified?** One case is a task that should take a long time, with many turns and double-checking. The other is a task that you cannot quickly check yourself, where you want the model to do more self-checking as it works. Move up a single level, rerun, and stop once it finishes the things you think it should.

**After switching models, return to the default.** Level names are identical across models, yet the same name does not mean the same amount of work on a different model. Suppose you tried a hard task on the least capable model, raised effort as high as possible, and still got weak results. On the next model up, do not stay on max. The more capable model may complete the task with less effort.

**When a new model arrives,** including a newer version of the one you use, rerun your usual tasks. A lower effort might give the same results more cheaply.